MCP servers can still show up in a Claude Agent SDK session that passed `mcpServers: {}` and an empty `settingSources` array (`setting_sources` in Python). If the session authenticated with a claude.ai login, those are claude.ai MCP connectors, which neither option removes. Any one of three settings turns them off: `ENABLE_CLAUDEAI_MCP_SERVERS=false` in `env`, `disableClaudeAiConnectors: true` in settings, or `strictMcpConfig: true`. A session whose `CLAUDE_CODE_OAUTH_TOKEN` contains a token from `claude setup-token` does not load them in the first place.